**Organization settings > Git providers (Claude Code on the web)**

Organization settings > Git providers is where Owners on Team and Enterprise plans turn on the GitHub link limit for Claude Code on the web. That setting restricts which GitHub organizations and personal accounts can be linked to a Claude organization. It is off by default, so the limit applies only after an Owner enables it. Anthropic announced the setting on December 1, 2026, and points to the Claude Code release notes for more details.